**Find the faults: a malformed eval trace**

A trace is the per-case transcript that an eval runner saves for the claude-api skill's eval report. The draft below, meant for a trading assistant built on Claude, departs from the format in three ways.

```json
{"turns": [
  {"role": "system", "content": "You are a helpful trading assistant."},
  {"role": "user", "content": "What's AAPL trading at?"},
  {"role": "tool_call", "name": "get_quote",
   "content": {"symbol": "AAPL"}},
  {"role": "assistant", "content": "AAPL is trading at $187.42."}
]}
```

**Fault 1: the wrapper object.** A trace file is a JSON list of turns in conversation order, with nothing around it.

**Fault 2: the arguments.** In a `tool_call` turn, `name` identifies the tool and `content` holds the arguments as a pretty-printed string. The draft uses an object. The turn may also carry an optional `thinking` field with the reasoning that came before the call.

**Fault 3: the missing output.** What the tool returned belongs in its own `tool_result` turn after the call, stored as a string in `content`. With one tool use, the roles run `system`, `user`, `tool_call`, `tool_result`, `assistant`.

The corrected file:

```json
[
  {"role": "system", "content": "You are a helpful trading assistant."},
  {"role": "user", "content": "What's AAPL trading at?"},
  {"role": "tool_call", "name": "get_quote",
   "content": "{\n  \"symbol\": \"AAPL\"\n}",
   "thinking": "Need the current price."},
  {"role": "tool_result", "content": "{\"price\": 187.42}"},
  {"role": "assistant", "content": "AAPL is trading at $187.42."}
]
```

Save it as `traces/<id>_rep<k>.json` inside the variant's directory, and do the same for every case in every variant. A report without these files offers no click-through, which means the app's behaviour on a case cannot be audited.